A new administrator at a publishing firm, Tomás, inherits a script whose output sometimes contains a message from Anthropic asking the company to reply by a certain date. He wants to know what kind of object this is and whether every such message carries a deadline request.

What he is seeing is a compliance review notice, which the beta Compliance API of the Claude API represents as a `BetaComplianceReviewNotice` object. It is a message that Anthropic sends to an organization. Its subject can be the organization's review cases or the organization as a whole. A request to respond by a date is one example of a notice; a warning and a question are two others, so Tomás shouldn't treat all of them as deadline requests.

To read one, he calls `GET /v1/compliance/review/notices/{notice_id}`, which an Admin API key with the `read:compliance_review_cases` scope can call.